When Jonas asks an AI for experiment ideas about his neuronal cultures, he gets suggestions that could come from any introductory textbook. He fixes this by typing out his background, and then has to type it all again the next day.

AI Fluency for Scientists, a beta course on Claude Academy, covers this in the section "Give AI the context and goals it needs." Its starting point is that AIs tend to give generic answers unless they have context about your work. The section shows what an AI needs to know to be helpful and how to make that context persist between sessions. Jonas would finish it with an AI that already knows his research, his methods and his goals, along with five experiments to try with it.